**One client per customer, authenticated with their token. Any gaps?**

*Architecture check: every Claude API call for a tenant goes through a client that holds the tenant's linked billing access token, including Message Batches.*

There's a gap. Some endpoints don't take a customer's access token, and Message Batches is one of them. They answer with a `403 permission_error` that has no error code. Route those calls through your operator service account, the service account that operates your OAuth app.

Two related limits apply in this beta. A request inside a batch can't bill a customer, so send it billed to you or its result is `errored` with `invalid_request_error`. An organization that Anthropic has limited to billing customers can't create batches at all.